Page size and total result count are different things in the Claude Tag API (beta, open only to Claude Enterprise organizations). The `ant` CLI and the SDK's auto-paginating iterator keep fetching pages, so they can return more than one page's worth of items. A developer working with cURL, or with `--format raw` in the CLI, makes every page request by hand. In all cases the page size accepts 1–100, fails with `400` outside that range, and is 20 unless you set `limit` (C#, Go: `Limit`).